Among the cross-validation techniques in the `/validate-data` skill of Anthropic's Data Analyst plugin are "reverse engineer" and "boundary checks". Reverse engineering is shown by example: if total revenue is X, per-user revenue times user count should approximately equal X. A boundary check filters the analysis down to a single day, a single user or a single category and asks whether those micro-results are sensible.